Two of Anthropic's SDKs reach Managed Agents agents (beta) by chaining method calls, where the Python SDK writes `client.beta.agents` with no parentheses. Those two are the Java SDK and the Rust SDK. A Rust developer checking an exact signature can read `api.md` in that SDK's repository. In both languages the chain is written `client.beta().agents()`.